At a cyber-range company verified for Claude Mythos 5.2, instructors run timed exercises in which trainees request a long walkthrough and watch the text arrive. Trainees complain that the clock runs down while they wait. The developer has considered swapping in a different model just for those moments but would prefer to stay on Claude Mythos 5.2.

Fast mode fits this case. It delivers faster output from Claude Mythos 5.2 in Messages API requests. The trade-off is cost: fast mode is billed at premium pricing, above the model's base rates of $8 per million input tokens and $40 per million output tokens. A sensible split is to use fast mode for the timed walkthroughs, where waiting hurts, and standard requests for exercise material prepared ahead of time.